Rafael is cleaning up the Zoom support chat code in a fitness studio's membership app. Throughout it, he finds branches that try an older field name whenever the newer one is missing. A teammate wants to keep all of them just in case, and Rafael would like a principle for deciding.

The Zoom plugin's virtual-agent skill offers one in its stability strategy for Zoom Virtual Agent integrations: keep a fallback path for legacy keys only where backward compatibility is required. The advice sits alongside the skill's guidance that integration code should follow the semantics of the current docs.

Rafael goes through the branches and asks of each whether backward compatibility is actually required at that point. Where it is, the fallback for the legacy key stays. The remaining branches do not meet the skill's condition, so he removes them.